# One Session, Moment by Moment: The Zoom Plugin's Flutter Event Pattern

This timeline follows a Flutter app built on the Zoom Video SDK through a single session, applying the "Event Handling Pattern" example from the partner-built Zoom plugin in the anthropics/knowledge-work-plugins GitHub repository.

**Around the join.** The app registers its SDK event listener, either before joining or immediately afterward. It maps `EventType` values to handlers, so each kind of event has code assigned to it. The plugin asks that those handlers keep their side-effects minimal and predictable.

**The session is joined.** The app fetches the users currently in the session. It renders the local preview, which shows the user's own video, along with remote tiles for the other participants.

**A second participant arrives.** The `onUserJoin` event comes in, and the app refreshes its participant list and rerenders.

**That participant turns off the camera.** The app receives `onUserVideoStatusChanged` and updates its UI state from the event.

**A microphone is muted.** The `onUserAudioStatusChanged` event drives the update in the same way. For both status events, the plugin's guidance is to avoid optimistic-only state, meaning an interface that assumes a change succeeded and never checks it against the event. The displayed video and audio status should follow what the events report.

**The participant leaves.** On `onUserLeave`, the app does what it did on `onUserJoin`: it refreshes the participant list and rerenders.

Across the session, the join and leave events lead to a list refresh and a rerender, while the two status events lead to an update of UI state.